Some jobs for Claude take minutes or hours and make many tool calls along the way. Others span several interactions and depend on the filesystem and the conversation history still being there from one interaction to the next. Both needs, long-running execution and stateful sessions, point to Claude Managed Agents, Anthropic's pre-built agent harness that runs in managed infrastructure and is currently in beta.